"Radiographic or other imaging assessments" is one item in Section 8.2, Safety and Other Assessments, of the clinical trial protocol template in the anthropics/healthcare clinical-trial-protocol skill. Writers state the specific imaging the trial requires and, as appropriate, describe what is needed to perform specialized imaging. Details on performing the imaging in a standard fashion, along with equipment specifications, may be placed in the study's MOP or a separate SOP, the companion documents that hold procedural detail outside the protocol.